**Q: I'm new to this and a bit nervous about spamming my team. Can I see what the daily-brief agent would write without it actually posting to Slack?**

You can do a dry run. In the daily-brief Managed Agents quickstart (anthropics/claude-quickstarts), open `agents/daily-brief/deployment.md`, set the `state` memory store to read-only, and apply the change:

```yaml
access: read_only
```

With that setting the agent posts nothing and prints the brief in its final message instead. It also cannot move a bookmark, the marker in the state store that records where each Slack channel or repository was last read. `scripts/run.sh` starts a run and prints the agent's last message, so you can read the brief there.